**I'm scripting team setup for Claude Enterprise. Can I make a new group from code, and can I pass the people and roles in the same call?**

You can create the group from code, but it starts empty. In the Admin API, `POST /v1/organizations/rbac_groups` takes a `name` of 1–255 characters and creates a group that has no roles and no members. The Enterprise Admin API key must carry the `write:rbac_groups` scope. With the Python SDK:

```python
client = anthropic.Anthropic()

group = client.beta.organization.rbac_groups.create(name="Engineering")

print(f"id: {group.id}")
```

Keep the returned `id`, because you add people afterwards with separate requests to `POST /v1/organizations/rbac_groups/{rbac_group_id}/members`. Group creation is available to Claude Enterprise (claude.ai) organizations and not to Claude Console organizations.